A Claude Platform administrator who later wants to take an AWS KMS key off a workspace, or swap it for a different one, will find that neither is possible. The choice of key and workspace therefore has to be right before the change is saved on the Claude Console's Data retention page. The step that can't be undone is attaching the customer-managed encryption key (CMEK) to the workspace.